**Getting dollar figures without typing them in**

Every month Tobias, who administers his company's Claude API organization, retypes spending figures into a finance spreadsheet. He wants a script to fetch them. The Cost API, one of the two main endpoints of Anthropic's Usage & Cost Admin API, returns financial data in USD with service breakdowns. It takes a GET request to `https://api.anthropic.com/v1/organizations/cost_report`, authenticated with an Admin API key from Claude Console (format `sk-ant-admin...`). The period is set by `starting_at` and `ending_at`, formatted as `%Y-%m-%dT%H:%M:%SZ`. Tobias keeps the key in an environment variable and never commits it to version control.

```python
import os
from datetime import datetime, time, timedelta
import requests

end_time = datetime.combine(datetime.utcnow(), time.min)
start_time = end_time - timedelta(days=7)
response = requests.get(
    "https://api.anthropic.com/v1/organizations/cost_report",
    headers={
        "anthropic-version": "2023-06-01",
        "x-api-key": os.getenv("ANTHROPIC_ADMIN_API_KEY"),
        "Content-Type": "application/json",
    },
    params={
        "starting_at": start_time.strftime("%Y-%m-%dT%H:%M:%SZ"),
        "ending_at": end_time.strftime("%Y-%m-%dT%H:%M:%SZ"),
    },
    timeout=30,
)
response.raise_for_status()
```